**Worked example: a pull request reviewer changes models**

A code review system, in which Claude reads code and makes improvements, is a natural use of Claude's text editor tool, which lets Claude view and edit files directly. A debugging assistant that diagnoses and fixes issues is another. Suppose a review system sends 2,000 Messages API requests a day, each including `text_editor_20250728` along with other Claude tools, and its owners plan to move from Claude Sonnet 4.6 (`claude-sonnet-4-6`) to Claude Opus 5.6 (`claude-opus-5-6`).

**Step 1: find each model's overhead.** The tool adds input tokens to the base tokens of a request. Claude Sonnet 4.6 belongs to the group of Claude 4.6 and earlier models, where the addition is 745 tokens. Claude Opus 5.6 belongs to the group of Claude 4.7 and later models, where it is 974 tokens, the figure that also applies to Claude Mythos Preview.

**Step 2: scale to daily volume.**

- Before: 2,000 × 745 = 1,490,000 input tokens
- After: 2,000 × 974 = 1,948,000 input tokens
- Increase: 229 per request, or 458,000 per day

These totals cover the text editor tool alone.

**Step 3: apply the right rate.** The text editor tool is priced the way other Claude tools are, through standard input and output token pricing for the model in use. After the move, the 1,948,000 tokens are therefore billed at the input rate of Claude Opus 5.6, so both the count and the applicable model rate need updating.

**Step 4: recheck versions.** Because the system combines tools, its owners confirm that the tool version matches the model now being called.